**Q: I run Claude Code in `bypassPermissions` mode so that nothing gets in its way. Shouldn't that make `/ship` watches easier? Mine never starts.**

It has the opposite effect. A session in `bypassPermissions` mode blocks the watch, which is Claude's ongoing work on your pull request after `/ship`'s review or when you type `/steward`.

Switch the session to a different permission mode, but don't choose plan mode. After switching, type `/steward` to start the watch without a second review. Use `/ship` instead if the message said to run `/ship` again or if your branch on GitHub has no pull request. Either way, include any base branch that you named earlier.